The CA fingerprint check is a manual audit that supplements Compliance API alerts for a Claude Enterprise MCP tunnel. It has two opening steps: print the certificate authority (CA) fingerprint of each install of the tunnel, then compare those fingerprints with **Certificates** on the tunnel's page in **Organization settings > Tunnels**. Run it once after setup and again on a schedule, since alerts shouldn't be the only form of monitoring.